**Over-Constrained Versus Under-Constrained Projects: A Comparison**

Phase 3 of the Intuition Pumps workflow, part of the scientific-problem-selection skill in Anthropic's Bio-Research plugin, critically evaluates newly generated research ideas against five common traps: The Truffle Hound, Applying Existing Tool to New System, Jumping on the First Idea, Too Many Fixed Parameters, and Too Few Fixed Parameters. The last two are opposite errors about parameters, meaning project choices such as technique, cell types and context.

| | Too Many Fixed Parameters (Trap #4) | Too Few Fixed Parameters (Trap #5) |
|---|---|---|
| Example | "I will use spatial transcriptomics to study antigen-presenting cell and T cell interactions in the tumor microenvironment." | "I want to do impactful work in cell engineering" |
| Problem | Fixing too much at the outset creates a poor technique-application match. | The vague goal leads to paralysis. |
| Self-check | Were more than 2 parameters fixed before starting? | Is there at least one concrete constraint to work with? |

The spatial transcriptomics plan locks in three things at once: the technique, the cell types and the context. According to the skill, the project fails if any assumption fails. The cell engineering goal has the reverse weakness, and the skill's remedy rests on the principle "Constraints engender creativity." It advises fixing one parameter at a time.

Parameters return in Phase 5, Idea Refinement and Output, where the skill tells Claude to help the user with four steps. The user crystallizes the idea (biological question, technical approach, novelty), then separates fixed parameters, which must remain constant, from floating ones, which can flex if obstacles arise. The remaining steps are identifying key assumptions, sorted into those about biology and those about technology capabilities, and sketching alternative paths, including a Plan B and whether the project can be designed to succeed regardless of outcome.